During an evening on-call shift, site reliability engineer Luca wants a quick terminal check on one of his organization's Claude keys. He has the key's ID from a ticket and no wish to write a program for a single lookup.

A curl command against the Retrieve API Key endpoint of Anthropic's Admin API does the job. Luca sets `API_KEY_ID` to the ID from the ticket and `ANTHROPIC_API_KEY` to an Admin API key, which this endpoint requires, then runs:

```bash
curl https://api.anthropic.com/v1/organizations/api_keys/$API_KEY_ID \
    -H 'anthropic-version: 2026-10-21' \
    -H "Authorization: Bearer $ANTHROPIC_API_KEY"
```

The Admin API key travels as a Bearer token in the `Authorization` header. The `anthropic-version` header, here `2026-10-21`, is optional. A 200 response carries an `APIKey` object with details such as the key's `name` and `status`, and without its secret value.